**Smallest Python smoke test to confirm tool withdrawal works on my account?**

Use the beta client in Anthropic's Python SDK, because mid-conversation tool changes are in beta. This call to `claude-opus-5-6` keeps `get_weather` in `tools` and withdraws it with a `tool_removal` block in a system message after the user turn:

```python
client = anthropic.Anthropic()

response = client.beta.messages.create(
    model="claude-opus-5-6",
    max_tokens=1024,
    betas=["inline-tools-2026-09-15"],
    tools=[{
        "name": "get_weather",
        "description": "Get the current weather for a location.",
        "input_schema": {
            "type": "object",
            "properties": {
                "location": {"type": "string", "description": "City name"},
            },
            "required": ["location"],
        },
    }],
    messages=[
        {"role": "user", "content": "Say OK."},
        {"role": "system", "content": [{
            "type": "tool_removal",
            "tool": {"type": "tool_reference", "name": "get_weather"},
        }]},
    ],
)

for block in response.content:
    if block.type == "text":
        print(block.text)
```

The loop prints only the text blocks. That header isn't supported on Amazon Bedrock or Google managed Google Cloud, which take `mid-conversation-tool-changes-2026-07-01`.